**The secret is stored, so how does the session use it?**

Creating a vault and adding a credential is the first half of giving a Claude Managed Agents (beta) agent a secret without writing it into a message, a system prompt, or the agent definition, none of which should ever hold a key. The second half happens at creation time: the session or deployment request has to name the vault by its ID. That ID is passed in `vault_ids` (Java `vaultIds`, PHP `vaultIDs`, C# `VaultIds`, Go `VaultIDs`).